"Connected GitHub organization" has two definitions for Bundle repositories in the Claude Tag API (beta, Claude Enterprise organizations only). On github.com, the organization has Claude's GitHub App installed and is connected in claude.ai. On a GitHub Enterprise host that's set up in claude.ai, the organization has that host's GitHub App installed. Personal accounts and suspended installations don't count. On both hosts, the GitHub App reaches the repositories that its installation covers.